Retiring a replaced beta MCP tunnel on a Docker Compose host, in Claude Enterprise, has two parts: the containers come down, and then the scheduled renewal job is removed from the host. The working directory decides which install is affected, and the directory of the new `mcp-tunnel-3` install would be the wrong one. From the old install's directory, the command is:

```bash
docker compose down
```